**Which key to press when a screen reader is running**

A student with low vision is reviewing his group's presentation with a screen reader. He reaches a slide and hesitates, unsure whether running a screen reader changes the key that takes him inside.

It doesn't. With a screen reader in Claude Slides or Claude Design, Return (Enter on Windows) is still the key for going into a slide or an artboard, the container that holds layers in a design. Return also chooses what to comment on once comment mode is on, which is the mode where the next thing chosen gets a comment.

Buttons accept two keys: either Return or Space presses a button. He can therefore press Space or Return on the "Comment" button in the artifact panel's header, tab to a slide object, and press Return to pick it. View-only access doesn't allow adding comments.